Whether open findings from Claude stop a merge depends on the GitHub repository's own rules. With nothing in those rules blocking it, a pull request can be merged with findings unresolved. Where branch protection is set to require conversation resolution, every finding's thread has to be resolved first. This applies to findings posted by Code Review, Claude's managed pull request review service.